**Q: I cloned the assistant-ui × Claude Managed Agents quickstart and can't find a database config anywhere. Is it really running without one?**

Yes. The quickstart, which lives at `managed-agents/assistant-ui` in the GitHub repository anthropics/claude-quickstarts, has no database. It is a Next.js chat app in which assistant-ui renders everything on screen. Each conversation corresponds to one Claude Managed Agents session, and that session runs a spreadsheet analyst agent and holds the transcript. The sidebar you see in the app is the list of those sessions, so the project contains no separate table of chats for you to configure.